After round 5 of an eval hill-climb on a Claude app is scored, the paragraph written after round 4 is replaced, not extended. The fresh text covers the story so far in one piece, and the up-to-date status table of all rounds stays above it. Nothing accumulates in append-only fashion. This wholesale rewrite, repeated each time a round gets its score, is how the `/claude-api hillclimb` workflow maintains its summary file, `narrative.md`.